Supplying only a PDF path to the field extraction script in Anthropic's example Agent Skill on Claude Platform yields a usage message and exit code 1. The Python entry point below requires both an input path and an output path.

```python
if __name__ == "__main__":
    if len(sys.argv) != 3:
        print(f"Usage: python {sys.argv[0]} <pdf_path> <output_json_path>")
        sys.exit(1)
    write_field_info(sys.argv[1], sys.argv[2])
```

With both arguments present, the called function reads the document using `PdfReader` from pypdf, collects its form fields and saves them with `json.dump`. That function is `write_field_info(pdf_path: str, output_path: str)`, and the script is `pdf/extract_fields.py`.